Developers working in C# or Go will find capitalized field names on the Claude Managed Agents resource that keeps text documents across sessions: `Name`, `Description` and `ID`, where Python uses `name`, `description` and `id`. The last of these matters when a session is set up, because attaching the resource means passing its identifier. A value such as `memstore_01Hx...` is recognizable by its `memstore_` prefix as the ID of a memory store, which is a beta feature.